**Q: Can any organization on the Claude API use organization-level webhooks, or are there exclusions?**

There is an exclusion: organization webhook endpoints are not available to organizations with HIPAA readiness enabled. These are the webhook endpoints that belong to the organization rather than to one of its workspaces, and the feature is in beta. Organizations without HIPAA readiness still have two conditions to meet. Anthropic turns the feature on for each organization, and every request to `GET /v1/organizations/webhooks` must include the header `anthropic-beta: webhooks-2026-10-07`. If either condition is unmet, the request returns `404`.